**Before or after the tool results?**

After them. When a Python agent loop on the Claude API asks a silent Claude for a status update, the system message carrying that request (turn-scoped, so it lasts until the next user message) comes last. Ahead of it sit the assistant message with all of `response.content` and then the user message with the `tool_result` blocks. On a final response, where `response.stop_reason != "tool_use"`, only the assistant message is appended before the loop breaks. This ordering belongs to Anthropic's beta quiet-agent reminder pattern.